Kenji's platform team reaches Claude through Amazon Bedrock. Their gateway adds credentials on the way out, so the client's own credential check gets in the way. They also deploy to edge runtimes and want to authenticate another service with a key.

The Anthropic TypeScript SDK (anthropic-sdk-typescript) added Bedrock features for these cases over four releases:

- 0.51.0 (2025-05-15) added `skipAuth` on the Bedrock client, which bypasses local auth requirements.
- 0.57.0 (2025-07-21) brought better edge runtime support.
- 0.82.0 (2026-04-01) added API key support in the Bedrock SDK.
- 0.85.0 (2026-04-07) created a Bedrock Mantle client.

For the gateway, Kenji uses `skipAuth`. The key-based service depends on the support introduced with 0.82.0, and any work with the Mantle client depends on 0.85.0.